The Claude Cookbook notebook "The chief of staff agent", published September 12, 2025, runs a Claude Agent SDK agent in plan mode with Python's `ClaudeSDKClient`. The client is opened as an async context manager, receives the prompt through `query()`, and streams messages back through `receive_response()`. The prompt is shortened here.

```python
from claude_agent_sdk import ClaudeAgentOptions, ClaudeSDKClient

MODEL = "claude-opus-5-5"
PLAN_PROMPT = "Restructure our engineering team for AI focus."
messages = []

async with ClaudeSDKClient(
    options=ClaudeAgentOptions(
        model=MODEL,
        permission_mode="plan",
        cwd="chief_of_staff_agent",
        setting_sources=["project"],
    )
) as agent:
    await agent.query(PLAN_PROMPT)
    async for msg in agent.receive_response():
        messages.append(msg)
```